**Plugins API reads: coverage and limits**

The Plugins API, part of the Admin API, accepts a Compliance Access Key with `read:compliance_org_data` for reads while the Compliance API is on. In a Claude Enterprise organization, that key can list and retrieve plugins, plugin versions and plugin marketplaces. It can also download a version's files and list a plugin's installation settings and shares. Despite the credential used, these calls count against the Admin API's rate limits and not the Compliance API's.